Not knowing every technical detail is no barrier to requesting an interactive diagram tool from Claude. Start by describing the experience you are after, and fold in constraints later, once you discover which problems break the build. Over time the request should state the subject being learned, the style of interaction (hover, click or tabs, for example), the origin of the data and the visual standard expected. A prompt with those four parts works as a design brief for Claude.